An informatics lead at a biotech company likes the idea of having Claude tidy up raw instrument files, but her company settled on its own internal data layout years ago. She doubts that a tool built around an outside standard can be of any use.

The Instrument Data to Allotrope skill for Claude is still an option. By default, `instrument-data-to-allotrope` converts raw laboratory instrument outputs such as CSV, Excel and TXT files into Allotrope Simple Model (ASM) JSON or flattened 2D CSVs. Users may customize the skill so that it uses their specific data schemas or file output formats in place of the Allotrope standard. Her team can download the skill's ZIP file, adapt the skill to target the company's own schema, and use it in Claude.ai or Claude Code.